**Cache breakpoints in `loop.py` (computer-use-best-practices)**

`loop.py`, the sampling loop of the computer-use-best-practices quickstart in Anthropic's claude-quickstarts repository, sets two prompt-caching breakpoints. A breakpoint marks the point up to which a request can be cached. One sits on the system prompt, and the other sits on the final tool-result block of the most recent user turn. Both have this form:

```
cache_control: {"type": "ephemeral"}
```

On the next call the API can serve everything up to the breakpoint from cache, at lower cost and with noticeably lower latency. Each turn's `[usage]` line shows `cache_read` versus `in`, which reveals the hit rate.